Marisol runs a small candle shop online and keeps her mailing list in Poptin. She wants to know whether she can handle her newsletters from Claude, from the first draft through to sending.

The Claude marketplace on claude.com lists a plugin for this, called Email Campaigns & Newsletters - Poptin. According to its listing, the plugin lets users draft and analyze email marketing campaigns, send test emails, and send, schedule, pause, resume, or delete campaigns in Poptin. For Marisol, that covers writing the spring sale announcement, mailing a test copy first, and then either sending the campaign or scheduling it for later. It also covers pausing, resuming, or deleting a campaign afterward. To get it, she opens the plugin's marketplace page and selects "Add to Claude", which opens in a new tab.